The identity team at a credit union has registered its member-FAQ agent server in Okta and handed over the details. The backend developer now has to make the server trust those logins.

On a self-hosted Claude Managed Agents server, an identity provider is a YAML entry under `auth.issuers` in the settings file:

```yaml
auth:
  issuers:
    - name: okta
      issuer_url: https://login.example.com/oauth2/default
      audiences: [api://cma-server]
      roles:
        - group: cma-admins
          role: admin
        - group: "eng-*"
          role: developer
```

`name` labels the issuer, `issuer_url` must equal the tokens' `iss` claim, `audiences` holds the values that `aud` can carry, and `roles` maps groups to roles. Restart the servers afterward.

These `roles` entries are unsafe with providers such as Google and GitHub Actions. All their customers share one issuer URL, so outsiders can get a token for your audience.